# Decision Guide: Which Claude Enterprise Model Setting Fits?

Claude Enterprise gives Owners and Primary Owners two kinds of spend control on usage-based billing. Spend limits decide where usage pauses. Model settings change how quickly members get there, because they shape how many tokens a task uses. A third piece, spend limit increase requests, gives a member who has reached a limit a way to keep going.

**First, decide who picks the model.** Some organizations set model choice centrally. Others leave it with members as part of learning to work well with Claude. The controls support either approach.

**To influence what most people run day to day,** use `Default model`. It sets the model that new conversations start on, either for the organization or for a custom role. Model choice has a direct effect on spend.

**To take certain models off the table,** use `Model access`. This setting determines which models are available at all, and it can also be set for the organization or for a custom role.

**To manage token use through effort,** adjust the effort level. Higher effort consumes more tokens than lower effort. Two things can be set: the level at which new conversations begin, and the highest level that members are allowed to select.

**To manage spend in unified Claude specifically,** consider `Efficient mode`. Unified Claude is the experience that brings chat and Claude Cowork together in one conversation. `Efficient mode` keeps it on Sonnet and Haiku models and starts new sessions at low effort. It can cover the whole organization or only specific custom roles. It leaves other products untouched, so it is not the control for spend outside unified Claude.